When a rider ends an e-scooter trip, the app collects a short remark and labels it positive or negative on the spot. The developer has been typing "don't overthink this" into the prompt, and wonders whether the request itself has a proper setting for that.

The Claude API has an effort setting. In the Python SDK, low effort is requested by passing `output_config={"effort": "low"}` to `client.messages.create(...)`. The `effort` key goes inside the `output_config` dictionary, which sits next to `model`, `max_tokens` and `messages`:

```python
response = client.messages.create(
    model="claude-haiku-5-5",
    max_tokens=1024,
    output_config={"effort": "low"},
    messages=[{"role": "user", "content":
        "Classify this as positive or negative: The brakes felt loose."}]
)
```

A two-way label on one sentence is the kind of simple, speed-critical task that `claude-haiku-5-5` is reserved for. The model costs $0.10 per 1M input tokens and $0.50 per 1M output tokens.